**Migration plan: rehearse on Claude Opus 5, then switch to Claude Opus 5.5**

*Situation.* A desktop automation service calls the Claude API with the earlier computer use tool, `computer_20251124`, and wants to run on Claude Opus 5.5. On the Claude API and Google Cloud, Claude Opus 5.5 accepts only the computer toolset (`computer_toolset_20260801`) and answers the earlier tool with a 400. Amazon Bedrock is the exception and still accepts `computer_20251124` for this model.

*Approach.* Change the tool first and the model second. Claude Opus 5 accepts both forms, which makes it the model for testing the request and agent-loop changes.

1. **Run the service on Claude Opus 5.** The existing `computer_20251124` requests are valid there.
2. **Replace the tool entry.** Swap it for the line below. Adding the toolset next to the old entry is not an option, since the two forms can't share a request.

   ```json
   {"type": "computer_toolset_20260801"}
   ```
3. **Rewrite the dispatcher.** Toolset calls arrive as `tool_use` blocks marked `"toolset_name": "computer"`, and the block's `name` is the member tool to run, such as `screenshot`, `left_click`, `type` or `zoom`. Loop over all of them, because a turn often contains several.
4. **Rewrite the reply.** The next `user` message holds one `tool_result` per call, each echoing `"toolset_name": "computer"`. Attach an image for `screenshot` and `zoom`; `OK` is enough for the other members.
5. **Test on Claude Opus 5** until the loop completes its tasks with the toolset.
6. **Change the model** to Claude Opus 5.5.